**Is there a ready-made list of the callbacks I need for a Zoom Video SDK app on Windows? I'd rather not type the whole class from scratch.**

Yes. The Zoom plugin for Claude, a partner-built plugin kept under `partner-built/zoom-plugin` in the GitHub repository anthropics/knowledge-work-plugins, ships a Windows Video SDK reference at `skills/video-sdk/windows/references/delegate-methods.md`. That file lists the callback methods of `IZoomVideoSDKDelegate`, the interface through which the SDK reports events to your app, and supplies a C++ template meant to be copied and filled in. The template class derives from the interface and marks every callback with `override`:

```cpp
class MyDelegate : public IZoomVideoSDKDelegate {
public:
    void onSessionJoin() override {
        // Called when successfully joined session
    }
    // ...remaining callbacks follow
};
```